**Resuming a Managed Agents session that went idle over a web setting**

Suppose a session in the Claude Managed Agents beta has stopped because a web search or web fetch setting that was once accepted failed a later check. The correction belongs in two places. Updating the tools of the affected session repairs that session, and updating the agent lets future sessions start from the corrected configuration. Once both changes are made, a fresh `user.message` continues the work. This sequence is the recovery procedure for the `session.error` event that such a failure emits.